**I've been reading through the Zoom Meeting SDK chat callbacks, and my understanding is that an edited message has its own callback, separate from the one about chat permissions. Have I got that straight?**

You have. `IMeetingChatCtrlEvent`, the SDK's chat event interface, keeps them apart. `onChatMessageEditNotification(IChatMsgInfo* chatMsg)` is called when a message is edited; the Windows example in the Zoom plugin for Claude (anthropics/knowledge-work-plugins) null-checks `chatMsg` and prints `chatMsg->GetContent()`. Changes to chat privileges arrive through `onChatStatusChangedNotification(ChatStatus* status)`. A third, similarly named callback, `onShareMeetingChatStatusChanged(bool isStart)`, reports that meeting chat sharing has started or stopped, and the example prints "started" when `isStart` is true and "stopped" otherwise.